**Q: Same server, same `anthropic` provider, but only some of my agents get a fallback model after a safety decline. Why the difference? This is self-hosted Claude Managed Agents.**

Check whether the agents without fallback pin an inference region. With `anthropic`, your server requests server-side fallback by default, which lets another Claude model answer a request that a safety classifier declined. Agents that pin the region where inference runs are the exception, and the server doesn't request fallback for them.

The pinning field is `inference_geo`, spelled `inferenceGeo` in Java and PHP and `InferenceGeo` in C# and Go. Every agent that leaves it unset gets the default behavior, unless you have set `inference.model_fallback` to `false` on the server.